**Q: I've run migrations for years, and the pain is always buried business rules and missing docs. What does Anthropic claim Claude Code can do about that?**

Anthropic's Code Modernization Playbook makes three claims about tools like Claude Code, which it described as using coding models like Sonnet 4 and Opus 4.1. First, the tools understand context across entire codebases. Second, they preserve critical business logic during migrations, which speaks to your concern about buried rules. Third, they generate comprehensive documentation where none previously existed. The playbook lists these capabilities right after calling the emergence of such tools a paradigm shift in how organizations approach the transformation of legacy systems.